**Questions Go developers ask about iterating `BetaToolRunner`**

The tool runner in Anthropic's Go SDK (`BetaToolRunner`, in beta) automates the tool use loop of the Claude API: it sends requests, executes the tools that Claude asks for, and returns their results. These answers cover how your code consumes that loop.

*I only care about the final answer. Which method do I call?*

Call `RunToCompletion()`. It is meant for simple one-shot usage and runs until there is a final response:

```go
message, err := runner.RunToCompletion(context.Background())
```

*Can I see the intermediate messages too?*

Yes. `All()` gives you an iterator, so you can process every message in the conversation. If you would rather advance the runner yourself, one step per call, use `NextMessage()`.

*How do I validate what is happening before the runner goes on?*

Step the runner with `NextMessage()` or `All()` and read each message as it arrives. The runner also exposes a public `Params` field, through which you can adjust the next request.

*Does the runner stream?*

There is a separate streaming variant. You construct it with `NewToolRunnerStreaming()` instead of `NewToolRunner`, and its iterator is `AllStreaming()`.

*What happens when a response stops with `pause_turn`?*

That stop reason appears when a server-side tool hits its iteration limit and the request has to be re-sent to continue. The runner resumes a `pause_turn` without any code from you.

*And when the output limit interrupts a tool call?*

If `max_tokens` cuts off a tool call, the runner does not run that call, so your handler function is not invoked for it.